**Q: The Claude API accepted this self-referencing schema in my failure test. So recursion works now, and my failure handling is fully covered?**

```json
{
  "type": "object",
  "properties": { "next": { "$ref": "#" } },
  "required": ["next"],
  "additionalProperties": false
}
```

No on both counts. Structured outputs don't support recursive schemas. The API accepts this particular one, and its only intended use is triggering the `schema_enforcement_failed` stop reason, which models later than Claude 5.5 can return when output doesn't match a schema.

Its coverage is narrow too. Streaming or not, the response's `content` is empty or holds only thinking. The test therefore never exercises your handling of JSON that is cut short or of strict tool calls. It also costs money, since the request is billed like any other.